**A half-finished rollout that seems harmless**

Late on a Friday, an engineer at a music-streaming company deploys an edit to its Claude Enterprise MCP tunnel on Kubernetes. The new pods never become Ready, but tool calls from Claude to the playlist server still work, so she considers leaving it until Monday.

The rollout needs correcting immediately. Calls are working because some old pods remain, and those pods serve only until they restart.

On Kubernetes, the change counts as complete when no old pod is left and each new pod is Ready, which means connected to Anthropic. These commands, shown with the default name `mcp-tunnel`, display the state:

```bash
kubectl -n mcp-tunnel rollout status deployment/mcp-tunnel
kubectl -n mcp-tunnel get pods -l app.kubernetes.io/component=gateway
```

She should find what stalled the rollout, correct it, and check again until both conditions hold.